**Porting note: moving domain entry code from Go to Rust on the Claude Tag API**

A team that rewrites its Claude Tag API client in another SDK language has to recheck how it names the fields of a domain entry. The API is in beta for Claude Enterprise organizations, and requests need the header `anthropic-beta: experimental-claude-tag-2026-10-21`. A domain entry belongs to a Bundle and allows or blocks requests to hosts.

| API field | C# and Go | Rust |
|---|---|---|
| `match` | `Match` | `request_match` |
| `action` | `Action` | `action` |

This pair of fields defines a duplicate. Any local comparison that the Go code performed should carry over with one property intact: the API pays no attention to how the lists inside `match` are ordered, so shuffled hosts don't make an entry new.

When an add or an update collides with an entry already in the Bundle, the response has status `409`, code `domain_already_exists`, and this message:

```text
another Bundle Domain of the bundle has the same match and action
```

"Bundle Domain" is how the messages refer to a domain entry. The ported client should read `error.details.domain_id`, which identifies the entry that was there first.

Two behaviors deserve a check after the port. First, the status handling: requests that change domain entries fail with `400` for every domain error apart from this one, so a branch that inspects only `400` responses will miss duplicates. Second, the bookkeeping after a refused update: nothing was applied, and the target entry continues to allow or block exactly what it did earlier. If the entry named in `domain_id` takes over its job, the client can delete the entry it tried to update.